**Q: Zoom Meeting SDK, Windows, C++. Where does the recording controller come from?**

It comes from the meeting service. Call `GetMeetingRecordingController()` on your `IMeetingService`, and it returns an `IMeetingRecordingController`, the interface used for local recording of meetings to MP4 files. The local recording example in the Zoom plugin for Claude keeps the pointer in a global variable and checks it for null before going further. Its initialization function begins like this:

```cpp
IMeetingRecordingController* g_recordController = nullptr;

void initializeRecording(IMeetingService* meetingService) {
    // Get recording controller
    g_recordController = meetingService->GetMeetingRecordingController();
    if (!g_recordController) {
        std::cerr << "Failed to get recording controller" << std::endl;
        return;
    }
}
```

The full example then goes on to register an event listener on that controller with `SetEvent`.